The slowest tasks in a Claude API workload are sometimes stalled rather than busy with long work. Once that is confirmed, there are three places to act: adjust how the client retries, leave headroom under the rate limits, and run compaction where the user isn't waiting on it. These anti-stall measures belong to the lever group called limits, retries and hedges.